**Safety Case and Transcript storage**, once connected, lets your team read copies of API requests and responses that workspaces retain after your organization gets Enterprise Frontier Safeguards (EFS). EFS is in beta on Claude Platform on AWS. Without that storage connected, your team can read a copy only when Anthropic flags it for your review. No third way to read these copies exists.